"Remote Control is only available when using Claude via api.anthropic.com" is fixed in Claude Code by unsetting the variable that the message names, such as `CLAUDE_CODE_USE_BEDROCK` or `ANTHROPIC_BASE_URL`, and restarting the session. You can instead start Remote Control from a session that talks to the Anthropic API directly. If the variable isn't set in your shell, check the `env` key in your settings files, which applies environment variables to every session. An enterprise cloud gateway sign-in made through `/login` has no variable to unset.